**Q: Something in Claude Code just won't work with my screen reader. Who do I tell, and what details do they need?**

Open an issue at the Claude Code GitHub repository: https://github.com/anthropics/claude-code/issues. That is the place for anything in Claude Code that doesn't work with your screen reader or your terminal. Mention your screen reader in the title of the issue. In the report itself, include these details about your setup:

- your operating system
- your terminal application
- your screen reader's name and version